**I just got a Claude for Teachers account. I assume I don't need to download anything from GitHub to use the lesson planning skills, right?**

Right. With a Claude for Teachers account there is no extra install, because the K-12 teacher skills are already installed for you. That covers all four skills from the anthropics/k12-teacher-skills repository: `k12-lesson-plan-creation`, `k12-lesson-differentiation`, `k12-lesson-prep` and `k12-check-for-understanding`. Manual setup applies only in other places. Anyone who wants the skills outside Claude for Teachers, in Claude Code for instance, has to load the plugin or the skills by hand.